**I'm on the workflow-breakdown exercise in AI Fluency for Scientists. Do I go straight to Claude, or am I supposed to do something myself first?**

You start alone. In this exercise from Claude Academy's AI Fluency for Scientists (beta), you pick a workflow you repeat and list its steps yourself. Next you go to your course chat and ask Claude to break down the same workflow into a table, to see whether you land somewhere different. Answer Claude's questions, then compare its list with yours. When the table is right, save it by sending this message in the same chat:

```
Save the table in my folder as a file called "workflow steps."
```